# Worked example: registering a managed service and a product under CVP

A security firm is already approved for Defense Access in Anthropic's Cyber Verification Program (CVP). It now wants to serve customers in two ways. One is a managed service, where its staff use Claude and hand over only finished, staff-reviewed deliverables. The other is a constrained product, a defensive tool whose customers can't direct the model or see its raw output. Constrained products are open for Defense Access and require data retention.

**Who applies.** An analyst volunteers but lacks the right role. External use applications must come from an Owner or Primary Owner of a Claude account, or an Admin of a Claude Console account, and that account must be approved for CVP. The firm's Console Admin takes over.

**What she does.** She reads the Anthropic Cyber Defender Program Requirements for the offering and tier. In the Verification Portal she opens Cyber Productization, selects "Register an offering," and completes the form for the managed service. She confirms the terms and accepts the Anthropic Cyber Defender Partner Addendum. She rereads everything before submitting, since a submitted application can't be edited or withdrawn. Then she repeats the whole sequence for the constrained product, because each offering needs its own application.

**What she skips.** A third idea, a chat tool that customers could prompt, is an unconstrained product. Applications for those aren't available yet.

**How long it takes.** The review target for a managed service or constrained product is about one week.

**What the firm holds back.** It launches neither offering until approval arrives. Serving customers without explicit approval violates the CVP terms and is grounds for removal. Anthropic may also review, narrow, or withdraw program access at any time, in its sole discretion, if it sees activity that violates its policies.